**Finding retired encryption keys for a Google Cloud project**

An External Key ID, a region code and an expiry timestamp make up each retired-key entry in the example response of the Claude API's beta Update Google-Managed Project Data Controls endpoint:

```json
{
  "expires_at": "2019-12-27T18:11:19.117Z",
  "external_key_id": "ekey_01SDCCSbTxrXDpWc1phhtcfK",
  "region": "us"
}
```

The `ekey_...` value sits in `external_key_id`, the code such as `"us"` in `region`, and the time in `expires_at`. Entries like this are listed in the `retired_keys` array, next to a `type` field whose example value is `"disabled"`. Both belong to `cmek`, the object for the customer-managed encryption key control.